**For the best chart reading from Claude Sonnet 5.5, I just turn effort up to `max`, right?**

That isn't the most effective first step. For charts, adding image tools helps Claude Sonnet 5.5 more than raising effort does. Image tools here means letting the model crop, zoom, or run code on the picture. In testing, Claude Sonnet 5.5 with such tools at `high` effort read charts more accurately than it did with no tools at `max` effort, and at a fraction of the cost. If your chart pipeline currently runs at `max` with no tools, adding a crop, zoom, or code tool and trying `high` is the change that this result supports.